Security model is the reference topic that marks out the reach of an MCP tunnel's protection in Claude Enterprise. It describes what a tunnel protects, and it also describes what remains outside that protection. A tunnel that carries Claude's calls to an MCP server, or to an OAuth authorization server, therefore shouldn't be treated as covering everything.